Equity valuation by Discounted Cash Flow (DCF) is covered by one component of Claude's Pitch Agent plugin. As the marketplace listing describes it, the financial data is retrieved from SEC filings and analyst reports, and the cash flow projections are built with a WACC (weighted average cost of capital) calculation. The component that creates these models is listed under the name `dcf-model`.